Two developers split the work on a virtual open-house app for estate agents: one writes the server, the other the web page. The front-end developer asks what values she must hand over to get a visitor into a viewing, and which of them has to agree with her colleague's side.

With the web Zoom Video SDK, a session is joined through one call, shown in the Session Join Pattern example of the Zoom plugin, a partner-built Claude plugin in Anthropic's knowledge-work-plugins repository:

```javascript
await client.join(topic, signature, userName, password);
```

The `topic` is the session name, and it must match the `tpc` value in the JWT. The `signature` is that Video SDK JWT, which comes from the server. `userName` is the display name, and `password` is the optional session password, which the example defaults to an empty string. The two developers need to agree on the session name so that `topic` and `tpc` are identical.